Drawing another participant's shared screen onto a canvas that the app owns is the older approach in the Zoom Video SDK for Web, marked as legacy. It is driven by the `active-share-change` event, whose payload reports a `state` and a `userId`. An `'Active'` state is the cue to render into the canvas with `stream.startShareView(receiveCanvas, userId)`, and an `'Inactive'` state is the cue for `stream.stopShareView()`.

```javascript
// state === 'Active'
await stream.startShareView(receiveCanvas, userId);
// state === 'Inactive'
await stream.stopShareView();
```